**Why some Bedrock values wait for user approval**

How a value reaches Claude Desktop on 3P, the third-party inference deployment, decides whether the user must approve it. An MDM profile, the local configuration file and the Enterprise Admin Console can set `inferenceBedrockProfile`, `inferenceBedrockAwsDir`, `inferenceBedrockAwsCliPath`, `inferenceBedrockSsoStartUrl`, `inferenceBedrockSsoRegion`, `inferenceBedrockSsoAccountId` and `inferenceBedrockSsoRoleName` without approval. If a bootstrap server delivers them, they take effect only once the user approves, except when machine-scoped device management set the server's address; `trustBootstrapDelivery` overrides this default. These keys, none of which Amazon Bedrock Mantle uses, carry the label "Consent required".